The `budget` field of a scheduled deployment, which sets a cost cap for each cron-triggered session in Claude Managed Agents (beta header `managed-agents-2026-04-01`), has update semantics that differ from a session's. It is accepted on create and on update, `budget: null` on update clears it, and a cleared cap can be added back later. Every change begins with the next fired session. Sessions already running retain the cap they were created with, unless changed through their own session update.